To turn an HTML file from a Claude Code session into an interactive page on claude.ai, Claude calls the `Artifact` tool. The resulting page, called an artifact, is private. Two sharing routes exist: a public link, or sharing within your organization on Team and Enterprise plans. Public links on Team and Enterprise depend on an Owner having turned public sharing on. Publishing works only with `/login` authentication and one of these plans: Pro, Max, Ultra, Team, or Enterprise.